**Q: Can I kick off a task at my desk and check it from my phone later? And does running in the cloud mean Claude can't touch my local files anymore?**

Yes to the first, and no to the second, provided that your organization allows each one. In unified Claude, the Claude Enterprise experience that merges chat and Cowork, tasks run in the cloud. That lets you start on desktop and pick the task up on web or mobile. Files on your own computer remain usable as well, and Claude reaches them through the Claude desktop app. Both abilities depend on what your organization permits, so if either one is missing for you, ask your admin or helpdesk whether it is allowed.